**Reading the source behind the packages in the sandbox image**

Elena is chasing an odd behavior in a tool that ships in `cma-sandbox`, the Alpine-based image that self-hosted Claude Managed Agents sandboxes run. She wants to see how the package was patched and has been guessing which upstream version matches.

For the image's GPL and LGPL packages, guessing is unnecessary. Each release publishes `cma-sandbox-source` under the same tag as the sandbox image. It contains the source of those packages as Alpine's build recipes and patches, plus the upstream archives they name. The image holds files only, so Elena copies them out to read them:

```sh
docker create --name cma-sandbox-source us-docker.pkg.dev/anthropic-public-registry/sandboxes/cma-sandbox-source:<version> -
docker cp cma-sandbox-source:/src . && docker rm cma-sandbox-source
```

She replaces `<version>` with the tag of the sandbox image that she runs.